# Questions and Answers: Classmethod's Engineers and Claude Code

Classmethod is a cloud integrator based in Japan. These answers draw on Anthropic's customer story about its use of Claude Code.

**How hard was Claude Code to learn?**
Claude Code is designed as a command-line interface (CLI). Anthropic describes the learning curve as virtually zero for developers already comfortable with terminal workflows. Classmethod's own statement was that it "has a low learning curve as a CLI tool," and the company noted seamless integration with existing development environments.

**Which technologies did it support?**
It supported Classmethod's full stack, including Ruby on Rails, Next.js and Terraform. The company said Claude Code handles GitHub Issues-based implementation and test descriptions.

**Did Classmethod single out any environment?**
It pointed to Google Apps Script (GAS): "The implementation accuracy is particularly excellent in GAS." Anthropic reports that GAS tasks that had consumed 24 hours were completed in 1 hour, a 96% reduction in processing time.

**Did engineers work differently?**
They began handling multiple services concurrently, in development structures that had been impossible at Classmethod's team size. The company put it as follows: "Parallelization of thinking enables simultaneous progress on multiple projects."

**What happened to work that had been waiting?**
Long-standing backlog items were completed with Claude Code. Among them were rich admin dashboards, Grafana MCP chat applications and dark mode implementations.